A tools developer wants nicer table output from one of the helper scripts in Anthropic's single agent loop kit. Her habit is to install a formatting package and import it, and she asks whether that is acceptable here.

For the scripts in `skill/scripts/`, it is not. The kit's CLAUDE.md says they stay dependency-free. The reason is how the skill travels: the Claude Code skill in `skill/` gets copied on its own into other repositories, namely the agent repos of people applying the kit to their own systems. A script that relied on an extra package would carry that requirement into every repository it lands in, without the rest of the kit.

She should write the formatting without adding a dependency, then run `python3 -m unittest discover tests` before calling the change done.